**Worked example: mapping an unfamiliar Redshift Serverless workgroup**

An agent using the redshift plugin from Anthropic's claude-tag-plugins repository wants to learn what a Serverless workgroup contains. The plugin's Redshift Data API reference offers four catalog actions, each taking the connection fields plus `MaxResults` and `NextToken`.

The agent starts with `ListDatabases`, which answers `{"Databases": ["dev", "prod", ...]}`. It then calls `ListSchemas`, which accepts a `SchemaPattern`, and narrows further with `ListTables`:

```json
{"WorkgroupName": "...", "Database": "dev", "SchemaPattern": "public", "TablePattern": "event%"}
```

Patterns follow SQL `LIKE` rules, with `%` and `_` as wildcards. Each table in the reply carries a `name`, `schema` and `type`. According to the reference, `ListSchemas`, `ListTables` and `DescribeTable` also accept `ConnectedDatabase`, which lets the caller browse a database other than the one it connects through (cross-database queries).

Next comes `DescribeTable` with `Schema` set to `public` and `Table` set to `events`. It returns `TableName` and a `ColumnList`, and a wide table can spread across several pages. One entry, trimmed to four of its fields:

```json
{"name": "id", "typeName": "int8", "nullable": 0, "tableName": "events"}
```

`typeName` holds the Redshift/Postgres type name, here `int8`; others include `numeric`, `varchar`, `timestamptz`, `super`, `geometry`, `hllsketch` and `varbyte`. A `nullable` of `0` means NOT NULL, and the other value is `1`.

Suppose the first call fails with a `ValidationException` about credentials. The usual cause is an identity that holds its `redshift-data:*` permissions, such as `redshift-data:ListTables` on the workgroup ARN, but lacks the permission to retrieve credentials. For Serverless, that permission is `redshift-serverless:GetCredentials` on the workgroup ARN.